**Q: My Claude support bot gets customer records back from a lookup tool, and customers sometimes ask it to guarantee a price. What should be off limits in its replies?**

Two guardrails apply here. First, remove personally identifiable information (PII), meaning data that identifies an individual, from responses. The exception is narrow: PII stays only when it is explicitly required and authorized, and both conditions have to hold.

Second, avoid contractual commitments. Ensure that the agent doesn't make promises or enter into agreements it isn't authorized to make. If guaranteeing a price falls outside what you have authorized, the chatbot should not offer that guarantee, however the customer phrases the request. Both measures belong to the guardrails recommended for a deployed Claude customer service chatbot.